**Q: New to this. If Claude wants to recursively delete the folder I'm working in using PowerShell, does Claude Code stop it outright?**

It depends on your permission mode, the setting that controls what Claude may do without asking. With the PowerShell tool enabled, `Remove-Item -Recurse` aimed at your working directory or one of its parents is handled like any other command that needs approval. In modes that ask, you get a prompt. In `auto` mode, the classifier model reviews it. In `dontAsk` mode, it's denied. Be careful with `bypassPermissions`, because that mode skips this check.

Two stricter cases are evaluated first. If the target is a system path, such as your home directory or a drive root, or a wildcard such as `*`, Claude Code denies the command in every mode without asking.